The pilot run in the Claude Code Migration Kit's `prompts/03-stress-test.md` sends the same `[3]` files used in the bakeoff through the production pipeline, in parallel with it. It matches the coming fan-out exactly: one implementer, two adversarial reviewers, one fixer, the same prompts and no special pilot versions. Reviewers carry one extra standing question, whether the implementer followed the rulebook, and cite the section for every deviation. A correct translation reached by quietly ignoring the rules is a failed pilot.